Priya kept her landscaping company's books in QuickBooks for years, then moved to Xero, and she wonders whether her monthly close with Claude will now look entirely different. The order of work stays the same. The month-end-prep skill in Anthropic's Small Business plugin, published in the GitHub repository anthropics/knowledge-work-plugins, carries a Xero reconciliation reference, xero-reconcile.md, written as a sibling of quickbooks-reconcile.md. Both ledgers go through the same close sequence and produce the same close packet. Two things change, because Xero's data model is different: which reads Claude makes to gather the month's figures, and which signal counts as "needs attention." For a Xero ledger that signal is bank lines still unreconciled at month end, where QuickBooks would show uncategorized transactions.